After you add hosts to a Claude Enterprise MCP tunnel that runs on Docker Compose, the question arises of which machine to use for the certificate authority (CA) fingerprint. The answer is the first host, inside its deployment directory. For release 3.0.0 or later, without your own server certificate, this is the command to run in that place:

```bash
sudo cat data/ca.crt | openssl x509 -noout -fingerprint -sha256 | cut -d= -f2 | tr -d : | tr A-F a-f
```